Naming the precise step where you get lost, stating what you should be able to do once the explanation lands, and supplying the file that a personalized workbook will draw on are three habits worth copying. A success test can be as concrete as being able to rework the reasoning alone with different numbers. Together these habits make up a good prompt for asking Claude Opus 5.5 to diagnose a misconception and build learning material around it.